**The resumable-upload script in the google-drive-api skill**

The google-drive-api skill in Anthropic's claude-tag-plugins includes a bash example that starts a Google Drive API v3 resumable upload. It measures the file with `wc -c`, which is portable across GNU and BSD/macOS, whereas `stat -c %s` is GNU-only. It takes the session URI from the `Location` header. A missing header means no session was created, so the script prints the error and skips the `PUT`.

```bash
SIZE=$(wc -c < demo.mp4 | tr -d ' ')

RESP=$(gdrive -X POST -i \
  "https://www.googleapis.com/upload/drive/v3/files?uploadType=resumable&fields=id" \
  -H "Content-Type: application/json; charset=UTF-8" \
  -H "X-Upload-Content-Type: video/mp4" \
  -H "X-Upload-Content-Length: ${SIZE}" \
  -d '{"name":"demo.mp4","parents":["FOLDER_ID"]}')
SESSION_URI=$(printf '%s' "$RESP" | grep -i '^location:' | tr -d '\r' | awk '{print $2}')

if [ -z "$SESSION_URI" ]; then printf '%s\n' "$RESP" >&2; else
  curl -sS -X PUT "${SESSION_URI}" -H "Content-Type: video/mp4" --data-binary "@demo.mp4"
fi
```